**Q: I've been through the C# runner's API twice looking for where the `tool_result` block gets handed to me for editing. Am I missing it?**

You aren't missing anything, because no such place exists. The Claude C# SDK's tool runner, the beta helper that executes tools when Claude calls them, builds the `tool_result` block internally and has no hook for altering it. Modifying a result before it's appended to the conversation is not currently supported in C#. That includes adding `cache_control`, the metadata that enables prompt caching on a tool result.

Error wording is something you can influence: throwing `BetaToolError` from inside the tool body produces a `tool_result` with `is_error: true` and the content you supply. Editing the block itself is available in the Python and TypeScript runners.